An IT manager at a college wonders whether staff will only type questions into an AI assistant, or whether they will bring in their own documents and work systems. Syracuse University's experience with Claude Enterprise, as Anthropic's case study reports it, leaned toward the second. Ryan Elstad, Senior Director and Architect for the university's Data and AI team, pointed to the rapid adoption of Claude connectors, which link Claude to other software. He named Microsoft 365, Confluence and Jira as examples. The case study also reported that the majority of Claude conversations at Syracuse included file uploads, meaning that most exchanges went beyond a text-only prompt.